A hotel booking platform runs two agents against one reservations MCP server, one for overbookings and one for cancellations. The developer wants a single vault for both but worries that their calls will blur together under one token.

With workload authorization grants, a by-request beta feature of Claude Managed Agents that lets agents call MCP servers as themselves, sharing a vault is fine. Tokens are issued per agent and per `wag` credential, so the overbooking agent and the cancellation agent each hold their own. The credential only says which server to call, and each grant carries the calling agent's ID.

Sharing happens across sessions of one agent: if ten overbooking sessions use the credential, all ten use the same token. An inline agent or an outcome evaluation gets no separate token and uses the one belonging to the session's agent.